"Get user's recordings" and "Get call recordings" are two Zoom Phone endpoints with similar but different granular OAuth scopes. According to the Zoom plugin's `granular-scopes.md` reference in anthropics/knowledge-work-plugins, the first uses `phone:read:list_recordings`, which is listed unsuffixed, as `:admin` and as `:master`. The second uses `phone:read:list_call_recordings` and has just the `:admin` and `:master` forms, which makes it the only endpoint in the Recordings group without an unsuffixed scope.